**I use the Claude app and want to turn on one of these skills, but I can't tell where to start. Is there anything I have to enable first?**

There is one prerequisite: skills require Code Execution and File Creation to be enabled. With that in place, browse the skills directory, the collection of partner-built skills at claude.com/connectors, and enable the skill you want in Settings > Capabilities > Skills. A skill teaches Claude a repeatable workflow tailored to how you work. These are the steps that Anthropic gave for the Claude apps on December 18, 2025.